A library's catalogue-tagging script was written for Claude Sonnet 3.7 and has barely been touched since. Its new maintainer opens the Claude Sonnet 5.6 migration guide, which tailors its steps to a starting model, and finds no entry for Claude Sonnet 3.7.

The Claude Sonnet 4 steps are the ones to follow, because they also cover earlier Sonnet models, Claude Sonnet 3.7 among them. Under **Migrating from**, the maintainer selects Claude Sonnet 4.

Those steps, which apply to Messages API code, say what to expect on Claude Sonnet 5.6. Thinking is always on, even for requests that never ask for it. Thinking budgets, sampling parameters such as `temperature`, prefill (ending `messages` with a partly written assistant turn), and forced tool use return errors. The script's model ID becomes `claude-sonnet-5-6` on the Claude API.